**New to this: my service runs in an AKS pod and needs to call the Claude API through our Entra tenant. What's the mechanism, and is the token file in my pod an Entra token?**

The mechanism is Entra Workload Identity, the Entra-mediated way for a pod in Azure Kubernetes Service (AKS) to authenticate to the Claude API with Workload Identity Federation. It links, or federates, a Kubernetes service account with a user-assigned managed identity in Azure.

The file in your pod is not an Entra token. Kubernetes projects a service account token into the pod at the path held in the `AZURE_FEDERATED_TOKEN_FILE` environment variable, and the AKS cluster's OpenID Connect (OIDC) issuer signs it. To stay on the Entra path, your workload trades that projected token for an Entra-issued access token first, and presents the Entra token to Anthropic.